The VideoDB plugin for Claude, which handles video editing, transcripts, summaries, clips, subtitles and video search, draws on account credits for some of its work. Its listing in the Claude marketplace names two things that use those credits: processing and GPU sandbox compute. The listing's wording is "Processing and GPU sandbox compute use account credits."